**Pull request conventions for preserved-thinking fixes**

These conventions cover code changes that stop a Claude API integration from rewriting earlier turns. On Claude Mythos 5.2, as on other models with preserved thinking, such a rewrite either drops the reasoning after the edit point (`drop_block`) or fails the request (`error`).

1. **Keep one cause per diff.** A fix for client-side truncation and a fix for a re-rendered system prompt are two diffs. Number them in the order in which they are applied.
2. **Show the effect as break share.** Break share is the fraction of conversations that lose reasoning. Give the figure before the change and the figure after it.
3. **Tag the status.** Three tags exist. "applied and measured" means that before-and-after numbers are in hand. "proposed" comes with the expected effect. "needs an eval" marks a behavior-affecting fix for which no eval exists, safety fixes aside.
4. **Record a decision when no code fix exists.** Some edit shapes have no append-only form, meaning no way to express them by only adding to the transcript. List them in the migration report under "Causes measured and decided", with the measurement taken, the cost of keeping the edit, and the setting chosen.
5. **Ship the production setting last.** Choosing `"error"` or `"drop_block"` is its own diff and needs explicit approval. Never put `"error"` in production while a measured but unfixed cause remains.

The report that accompanies the series says what was set where for the production setting, the CI replay and the alert. Its final item names whatever is outstanding: a measurement budget, an eval prerequisite, or the statement "no changes recommended".